Suppose a service works today, and a developer edits one line so that its Messages API calls name `claude-opus-5-6`. Success is not guaranteed, since the rest of each request still has to satisfy the new model's rules. A request that breaks one of them can fail with a 400 status even though the previous model handled it. Updating the ID is therefore only one part of migrating to Claude Opus 5.6.